**Q: Since a CIM is meant to sell the company, I figured the cim-builder skill would be happy with a line like "Strong growth". Wouldn't it?**

It would not. The drafting guidelines of the cim-builder skill in Anthropic's Investment Banking plugin say to support every claim in a Confidential Information Memorandum (CIM) with data. Their illustrative example replaces "Strong growth" with "Revenue grew at a 15% CAGR from 2021-2024", where CAGR is compound annual growth rate. The prescribed tone is professional, factual and compelling but not hyperbolic. The guidelines also ask for a narrative explaining why the business is attractive, defensible and positioned for growth, and for charts and graphs showing financial trends, market size and competitive positioning.